**Change request: retire the translation subagent from the weekly newsletter job**

*Context.* The newsletter is drafted by a scheduled deployment in Claude Managed Agents (beta, `managed-agents-2026-04-01`), which starts an agent session on a cron schedule. Its agent uses a translation subagent that was archived this morning.

*What happens if we do nothing.* The next trigger records a failed run with `agent_archived_error` and pauses the deployment. That state can be recovered from.

*Rejected option: archive the main agent and build a new one.* Archiving the agent that a deployment runs also archives the deployment, in the same operation and without recording a run. Archived is terminal.

*Rejected option: archive the deployment while we work.* `client.beta.deployments.archive(id)` stops the schedule for good and blocks any later modification. The reversible stop in the Python SDK is `client.beta.deployments.pause(id)`, paired with `client.beta.deployments.unpause(id)`.

*Recovery plan once the deployment is paused:*

1. Update the agent to remove the archived subagent, or to replace it.
2. Update the deployment with the same agent ID in `agent`. The ID doesn't change, yet the step is required: a deployment keeps its agent version when the agent is edited, and this update moves it to the latest version.
3. Unpause.

Skipping step 2 would leave the deployment on the old version, which still includes the archived subagent.

*Verification.* Our webhook handler needs no polling to follow the work. Deployment lifecycle changes (created, updated, paused, unpaused, archived, deleted) arrive as `deployment.*` events, so steps 2 and 3 should appear as an update and an unpause. An archived event would mean that the deployment can no longer be modified.